Devon, a school bursar, once forwarded a budget to the governors with three cells showing error codes where totals should have been. Before trying an agent on next year's budget, he wants to know what standard it is told to meet.

The `xlsx` skill in the Excel demo of Anthropic's claude-agent-sdk-demos repository, a set of spreadsheet instructions for Claude, states the standard among its requirements for all Excel files: "Every Excel model MUST be delivered with ZERO formula errors". It names five error values: #REF!, #DIV/0!, #VALUE!, #N/A and #NAME?. The skill's workflow notes explain four of them: #REF! is an invalid cell reference, #DIV/0! is division by zero, #VALUE! is a wrong data type in a formula, and #NAME? is an unrecognized formula name. A budget that still shows any one of the five falls short of the requirement.